A help desk ticket lands with Ana, who administers Slack for a hospital supply company: a warehouse lead was told "Claude can't work with you in this conversation" in a channel shared across workspaces in the Enterprise Grid. Ana wants to know what to check.

Claude Tag shows this notice for any of three reasons. Two of them involve the sender's home workspace, which is the one Slack lists as the workspace on their account.

- The sender's home workspace is paired to a different Claude organization.
- The sender isn't in any of the company's paired workspaces, and another Claude organization is paired to a workspace in the Grid.
- The sender isn't in any of the paired workspaces, and Slack doesn't report a home workspace for them.

Ana can narrow it down by looking at the lead's home workspace, their workspace memberships, and which Claude organizations are paired in the Grid.